**Dependencies for html-plan? Trying to keep this machine lean.**

There is just one, `node`. The html-plan community plugin, which produces a plan as one HTML page through the `/html-plan` slash command, uses `node` to pack that page into a single file. Its README states the requirement in full as: "Needs `node` to pack the page into a single file. No other dependencies."

If `node` is already on your machine, the plugin's stated dependencies are covered. If it is missing, install it, since the packing step that yields the single file relies on it.